**Queued retries and the 5-minute window after a refusal**

A background job that retries refused Claude API requests can't wait long: the handoff to another model has to be sent within 5 minutes. The retry names, in `model`, a model that a fallback credit retry allows. It has no `fallbacks` field, and it places the token from the refusal in `resumption.token`. Message thread users send the whole conversation, either without `thread` or in a new create request. This procedure applies to Resumable Messages (beta) refusals whose resumption type is `available_on_other_model`.